Amara is a finance student who added the ORTEX plugin to Claude a minute ago, on a classmate's advice. She is looking at an empty conversation and has no idea what the plugin holds or what to ask first.

The plugin, which brings ORTEX's stock and financial data inside Claude, includes a skill for this moment. It is named `get-started`, and its stated purpose is to "Introduce the ORTEX plugin."

The skill's description lists the occasions it is meant for: when the user has just added ORTEX, asks what ORTEX can do here, asks what data is available, or asks how to start using it. Amara already meets the first condition. She could also type a plain question, such as what data ORTEX makes available or how to begin, since both match the uses that the `get-started` description names.